**We left the scheduler at its defaults on our self-hosted Claude Managed Agents server. I've been assuming the server has one pool of 128 turns, so a big dynamic workflow takes its share out of the 128 that everything else uses. Is that right?**

No, the two numbers add up. With the default `scheduler.max_concurrent_turns`, each server runs as many as 128 workflow agents at once in addition to its 128 other turns. Workflow agents are the agents started by the script that an agent writes under dynamic workflows, a beta feature.

For capacity planning, this means a fully busy server carries both loads together: 128 workflow agents plus 128 turns of other work. If your runs often come close to 128 concurrent workflow agents, give each server 4 vCPUs and 8 GiB of memory.